# Decision guide: which setup and authentication path fits your Claude Managed Agents project?

Claude Managed Agents is offered in beta on four platforms: the Claude API, Amazon Bedrock, Claude Platform on AWS, and Claude Models on Google Cloud (Anthropic managed). Two questions determine how you get started.

**Which platform are you on?**

If you use Claude Platform on AWS or Claude Models on Google Cloud (Anthropic managed), follow the setup steps of that platform, then adapt examples written for the Claude API. If you use the Claude API, you need a Claude Console account, available at platform.claude.com, and a way to authenticate.

**On the Claude API, where does your code run?**

| Situation | Choice |
| --- | --- |
| Local development | Sign in with the `ant` CLI, the recommended option |
| CI, or a server with an identity provider | Set up Workload Identity Federation |
| You want to use an API key | Create a key and export it as `ANTHROPIC_API_KEY` |

The CLI route comes down to running `ant auth login`. From then on, both the Anthropic SDK and the CLI use your credentials with no further configuration.

The API key route sets a variable for the current shell session:

```bash
export ANTHROPIC_API_KEY="sk-ant-..."
```

The SDK and the CLI both read that variable automatically. The two routes interact: the automatic use of your CLI sign-in holds only while `ANTHROPIC_API_KEY` is unset. A developer who wants to work with the signed-in credentials should therefore leave the variable out of the shell.